**Passing the Claude Code client name upstream**

To let the upstream learn which client produced a request, for instance `cli` or `sdk-ts`, an LLM gateway should forward the `metadata.user_id` field without modification. Starting with v2.1.346, Claude Code can place the client name from its system prompt attribution block in the JSON string stored in that field. A missing name doesn't cause a request to fail, and the name is absent whenever `CLAUDE_CODE_ATTRIBUTION_HEADER=0` is set, since that setting drops it along with the attribution block. The key that carries the name is `cc_entrypoint`.